**Decision guide: create a run, drive a device or check the tooling**

This guide covers three choices inside Testing, a Claude marketplace plugin. The plugin connects to the Kobiton mobile testing platform through api.kobiton.com, and its listing says that it serves to manage devices, run automation suites and view test results.

**Do you have a test case or a test suite?** Choose the create-test-run skill. It turns a test case or suite into a Kobiton test run, and afterwards it offers to monitor that run. A full specification is not required. If you give partial details, or no more than a test case id, the skill's instructions call for sensible defaults to supply what is missing.

**Do you have a reserved device and a goal that you can state in words?** Choose the drive-automation-session skill. It controls a Kobiton device from a natural-language intent, and it is described for a device that has already been reserved. The skill opens an automation Appium session directly against the Kobiton WebDriver hub. From there it proceeds in an observe-decide-act loop.

**Is your question about the tooling rather than the app?** Run the health-check command:

```
/doctor
```

It checks the Kobiton automate plugin, covering the command-line interface (CLI), credentials and profile. All of the checks are read-only.

In short, an existing test case or suite points to create-test-run, a stated intent with a reserved device points to drive-automation-session, and a doubt about the CLI, credentials or profile points to /doctor.